**Do Claude artifacts have persistent storage? MCP?**

Both are supported. In an update dated October 21, 2025, Anthropic announced: "Artifacts now support MCP and persistent storage." MCP stands for Model Context Protocol, and artifacts are the shareable apps, tools and games that users create by describing an idea to Claude. The update was added to Anthropic's June 25, 2025 announcement, which had introduced a dedicated artifacts space in the Claude app and the ability to embed AI capabilities into artifacts. The note on MCP and persistent storage came about four months after that launch.